**My understanding is that an MCP tool returning data should offer JSON output for code to consume, alongside something people can read. Is that what Anthropic recommends?**

Yes. In the anthropics/skills GitHub repository, the mcp-builder skill's best practices reference says all MCP tools that return data should support both JSON and Markdown response formats. The JSON format, selected with `response_format="json"`, is the one meant for programmatic processing. It should be machine-readable structured data, include all available fields and metadata, and keep field names and types consistent. Markdown is the counterpart intended for human readability.